**Q: Is output from Claude Fable 5.1 marked as AI-generated? Do I need to switch something on?**

It is marked, and you have nothing to enable: marking needs no changes to your requests or to how you handle responses. Two mechanisms are involved.

Text that Claude Fable 5.1 and Claude Mythos 5.1 generate carries Anthropic's text watermark.

Files are marked differently. Supported image, video, and audio files that Claude produces through the code execution tool carry C2PA Content Credentials when you retrieve them through the Files API on the Claude API.